creating-tables is the skill in the Grasp plugin for Claude that deals with long lists, also called source universes. It is used when the user wants to find, build, generate, source, map or import such a list. The entries can be companies, targets, peers, competitors, buyers, acquirers, investors or M&A/deal transactions.